**Q: Need to find where login lives in our app and how it flows. Best way to ask Claude Code?**

Use three prompts in order. The first locates the relevant files:

```text
find the files that handle user authentication
```

The second gets context on how those components interact:

```text
how do these authentication files work together?
```

The third asks Claude Code for the execution flow:

```text
trace the login process from front-end to database
```

This pattern of files, then interactions, then flow applies to any feature you need to locate, with the wording adapted to your project. Be specific about what you are looking for, and describe it in the project's own domain language, meaning the terms that the project uses for its concepts.